**I avoid `--tool-arg` for things like ZIP codes and version strings, since I assume the MCP Inspector CLI turns `version=1.10` into the number 1.1. Am I right?**

Not when the tool's input schema declares the property as `"type": "string"`. In that case the MCP Inspector CLI (`mcp-inspector --cli`) sends the text exactly as you typed it: `version=1.10` arrives as `"1.10"` and `zip=10001` arrives as `"10001"`.

Properties declared `number`, `integer`, `boolean`, `object` or `array` are JSON-parsed instead, which is why `count=1` is sent as the number `1`. If you give such a property a value that doesn't parse to its declared type, the run ends with a usage error, exit code `1`, and the message names the offending key.